**Q: Our batch job pulls secrets from a vault at startup instead of exporting environment variables. Does the Claude Python SDK force me to use an env var for the key?**

A: No. A Developer API key, the secret you create in the Claude Console to call Claude, can reach the Python client in two ways. With no arguments, `Anthropic()` looks for it in the `ANTHROPIC_API_KEY` environment variable, which is also where the other Claude SDKs and the Claude CLI read it. For your setup, load the key from the secrets manager and hand it to the constructor through `api_key`:

```python
# Key comes from ANTHROPIC_API_KEY
client = Anthropic()

# Key comes from your secrets manager
client = Anthropic(api_key=key_from_your_secrets_manager)
```

Either way, the key's value stays out of source control.